An intern at a design agency is wiring up her first app for use inside Zoom. The console first complains that something doesn't exist. After her attempted fix, it complains that she declared something twice.

Both errors appear in the Zoom Apps SDK troubleshooting guide of the Zoom plugin in Anthropic's knowledge-work-plugins repository.

`zoomSdk is not defined` means the SDK script was not loaded. The page needs this tag:

```html
<script src="https://appssdk.zoom.us/sdk.js"></script>
```

`SyntaxError: redeclaration of non-configurable global property` comes from declaring `let zoomSdk` in the app's own code. The guide says to use a different variable name and read the SDK from `window`:

```javascript
let sdk = window.zoomSdk
```

The guide's workflow sorts JavaScript console errors by these keywords: "not defined" points to the missing script, and "redeclaration" points to the variable declaration.